Given five thinking blocks numbered 1 to 5 in a Claude API conversation, a client can replay 3, 4 and 5, or 1, 2 and 3, or none at all. Replaying 1, 2, 4 and 5 is not allowed, because the kept blocks no longer form a continuous stretch of the original order. If the last assistant turn holds a `tool_use` with no `tool_result` yet, its thinking should stay. These are the preserved-thinking rules for leaving out thinking: from the start (oldest first), from the end, or all blocks.